Creating a certificate authority (CA) is fine with the systems developer at a regional orchestra. Remembering to renew a server certificate between concert seasons is the part he expects to forget. His host, which links Claude to the sheet-music library, can't be given access to `api.anthropic.com`.

The your own CA option for MCP tunnels in Claude Enterprise splits the work that way. He creates the CA, and an Owner (Owner or Primary Owner) adds it in claude.ai. The tunnel stack's setup component then issues and renews the server certificate.

With this option, the CA key is in the deployment. Keeping the key out, or deploying with `kubectl apply` or Kustomize, would require the your own server certificate option instead. Replacing the CA before it expires remains his task.